**How much of our code does the enum removal in Anthropic's Java SDK v3 touch? Is every `Type` enum gone?**

Only some are. Java SDK v3, for Claude API version 2026-10-21, removes the enum where a required field can hold just one value, such as the nested class `BetaManagedAgentsTextBlock.Type` with its single member `TEXT`. Those fields are now a `JsonValue` that the builder fills in, as `TextBlockParam`'s already was.

Nearly all of them are the `type` of a class under `com.anthropic.models.beta`, in `agents`, `deploymentruns`, `deployments`, `dreams`, `environments`, `memorystores`, `sessions`, `userprofiles`, and `vaults`, so start your search there.

Optional fields are untouched: the `type` of `BetaManagedAgentsBashToolConfigParams`, for instance, keeps its enum. The JSON that the SDK sends and reads stays the same.